Turning a dispute into a pre-agreed line item is the benefit claimed for an assumption that is written where the customer can see it and paired with a price, such as an added USD 1,800 if a crane or lift is needed for roof access in place of the existing ladder. Such wording is said to have saved more margin than any refinement to pricing. That claim belongs to the discovery extraction reference in the proposal-builder skill of Anthropic's Small Business plugin.